Late in a deal, a transactional lawyer learns that a defined term has changed and must now be corrected across twenty linked documents. Spellbook Associate makes complex edits across many documents at once, so one changed term ripples correctly through an entire deal. Senior Engineer Jordan Weir described where the difficulty lies: "If you're editing five documents, it's easy. If you're editing 20, it's harder. If you're editing 20 with a thousand other documents in context, it's harder still." For signed contracts, Spellbook's library and repository features index a firm's agreements and the questions it always asks of them. A team holding 10,000 signed agreements can use them to find exactly which ones to re-evaluate when the law changes.